**Q: Apart from searching and booking, does the LetsFG plugin have tools for things like my preferences, my profile or trip ideas?**

It does. The LetsFG listing in the Claude marketplace includes several tools outside the flight and hotel groups. Two concern destinations: `explore_destinations` and `present_destinations`. Three handle preferences: `add_preference`, `get_preferences` and `remove_preference`. For the traveller's profile and account there are `get_traveller_profile`, `edit_my_details` and `change_payment_method`. One more, `answer_booking_question`, rounds out the set. LetsFG gives only the names of these nine tools in its listing, with no description of their inputs or outputs.